To make Claude-powered agents easier to monitor and optimize, a team can have traces and performance telemetry captured automatically. Two ready-made integrations do this capturing, one for Anthropic and one for the Claude Agent SDK. Both come out of the box from Datadog, which describes them on the Claude Marketplace page for its product Datadog Agent Observability.